Pasting forty survey responses into a conversation worked fine for a market researcher last spring. This year his survey archive runs to millions of entries, and only a handful would fit in a single chat with Claude.

The Rippit plugin from the Claude marketplace addresses this gap. First the data has to reach Rippit, which can happen in three ways: by connecting business tools, by uploading files, or by sending data through Rippit's bulk ingest API. After that, according to Rippit's marketplace listing, Claude can query millions of records in seconds and run AI analysis across every row of a dataset, rather than only the few rows that fit in a conversation. The researcher could upload his files and have Claude analyze the full archive through Rippit.